# Worked example: three customers ask for Enterprise Frontier Safeguards

A platform built on Claude offers Enterprise Frontier Safeguards (EFS) and follows the standard onboarding flow: check eligibility, create and mark a user profile, and wait for Anthropic's approval. The user profile is what Anthropic approves. This platform has no criteria of its own that Anthropic approved in writing. If it did, it would apply them before Anthropic's eligibility list.

**Customer A has no direct agreement with the platform.** The check ends there. A direct agreement is a condition of eligibility, so A is served as a customer without EFS.

**Customer B has a direct agreement but isn't on the list.** The platform asks its Anthropic account team about B. Until Anthropic approves B, B is also a customer without EFS.

**Customer C has a direct agreement and is on the list.** C is eligible and has nothing to complete with Anthropic. Being listed doesn't amount to EFS approval, so the platform still has to mark C.

C doesn't serve Claude to customers of its own, so one user profile is right; otherwise two would be used. C doesn't buy API access from the platform either, so an Organization Admin uses the Claude Console. The admin opens the User profiles page and follows **Add user profile**. Had C already had a profile, turning on **EFS eligible** would mark it. The match ran against an older list version, so the admin picks that version under **Eligibility list version** in place of the preselected newest one. The user profile ID is then stored with C's customer record.

C's requests stay out of the workspace with EFS on for now, because Anthropic can refuse them there until it approves the profile.